A sales director at a logistics software company wants to know what an AI assistant could amount to for her business development reps, beyond answering one question at a time. John Albert, a business development rep at Anthropic, described his own team's result in an August 7, 2026 article, "How Anthropic's business development team uses Claude to run inbound and outbound at scale." He wrote that the team's skills, its scheduled tasks and the context it has curated together turn Claude into "an always-on business development partner." His article describes what runs without a prompt from a rep: an inbox skill that drafts replies every hour, a lead scan that runs on a schedule through the day, and overnight research across a rep's accounts. The curated context includes a sales knowledge base, outbound guidance and ideal customer profile criteria.